**From a hunch about wording to a measured gain**

Removing "don't nitpick" or adding a request for full coverage may look like an improvement to a review prompt, but only measurement confirms it. When adjusting code-review prompts for Claude Sonnet 5, run each revision on part of your test cases or evals and repeat. The numbers to watch are recall, meaning how many genuine bugs end up reported, or the F1 score, a single figure that balances recall and precision.